# How Claude loads a skill

A skill in the Claude apps is a directory of instructions, scripts, and resources that Claude loads dynamically to handle a specific task. Every skill includes a file named `SKILL.md`, which defines when the skill should be activated and which instructions Claude should follow.

## Three stages of loading

Claude doesn't read the full contents of every skill when a conversation begins. Loading happens in three stages:

1. **Knowing what's available.** Claude sees the name and one-line description of each skill.
2. **Loading the one that fits.** When a request matches a description, Claude reads the instructions in that skill's `SKILL.md`.
3. **Opening extra files.** Scripts and reference files are opened only when needed, if the instructions point to them.

The description is visible to Claude before the skill is used, which is why its wording matters.

## What this means in a conversation

There are two ways to bring a skill into a conversation in claude.ai or the Claude desktop app. The first is to describe the task in ordinary words. If a skill is turned on and the task matches its description, Claude loads it. The second is to choose the skill directly by typing `/` in the message box and selecting it.

## Availability

Skills are offered on the Free, Pro, Max, Ultra, Team, and Enterprise plans. They run in Claude's code sandbox, so the **Code execution and file creation** setting must be on before any skill can be used.